**Q: Every session on our Claude Code self-hosted runner logs a warning starting with `governed git: GIT_SSL_CAINFO is set`. Is something broken?**

Not necessarily. Read to the end of the line, which says whether you need to change anything. When `GIT_SSL_CAINFO` or `GIT_SSL_NO_VERIFY` is set, a runner on Claude Code v2.1.283 or later logs a `[runner:warn]` line for each session that uses Anthropic-managed git, the mode where Anthropic serves the session's git. It begins with one of these:

```
governed git: GIT_SSL_CAINFO is set
governed git: GIT_SSL_NO_VERIFY is set
```

The line reports what the runner did with that variable for its own git, for git inside the session and for your lifecycle hooks. Self-hosted environments are in public beta on Team and Enterprise plans.